**Finding which part of Claude's answer used which document**

To tell which words in an answer rest on a retrieved document, an app looks at the response one piece at a time. When documents are sent as `search_result` blocks with citations enabled, the Claude API splits the answer into blocks with `"type": "text"`, and Claude's words are in each block's `text` field. Any block that relies on a search result carries one more field, a list named `citations`. For example, the block reading "You can start a return from the Orders page." lists a citation to the article "How to return an item."